Background work in a `claude -p` run, Claude Code's non-interactive mode, can end before it has finished or timed out. One reason is spending: when a budget cap has been set and the run hits it, Claude Code no longer waits and shuts down whatever background work is left. The flag that sets this cap is `--max-budget-usd`.